After a reorganization, Carlos moved his inventory plugin into his company's shared GitHub repository, under a new folder. He searches the plugin's settings for a place to point the existing listing at the new location.

No such field exists. In Anthropic's directory, a submission's repository and folder can't be changed after it is submitted. The **Settings** tab lets him change the tracked branch or tag, where the directory looks for new versions, but not the repository or folder.

To list the plugin from its new home, Carlos creates a new submission. In the developer portal at claude.ai/directory/manage he selects **Submit new**, then **Plugin bundle**, and gives the new repository and folder. His connected GitHub account must be able to push to that repository, and the submission counts toward his organization's limit of 10 in any 24-hour period.